Channels in Claude Code are MCP servers that push messages from non-Claude sources into a local session that is already running. A channel neither spawns a fresh cloud session nor waits to be polled. Delivery happens only while the session is open, so an always-on setup means running Claude in a background process or persistent terminal. The feature is in research preview, requires Anthropic authentication through claude.ai or a Console API key, and is unavailable on Amazon Bedrock, Google Cloud's Agent Platform, and Microsoft Foundry. Team and Enterprise organizations must explicitly enable it.